An invoice from a travel-guide startup to a tourism board looks light. The startup rebills Claude costs by client, and a writer had labelled her chat with the board's code before launching a long claude.ai Research run on regional festivals.

The startup's numbers come from Claude Platform's Usage and Cost Analytics API (beta header `analytics-usage-cost-2026-08-24`), grouped by `tags.claude_apps[<key>]`, the dimension for chat and session tags. In that report, part of each claude.ai Research run's cost lands in a row whose `tags.claude_apps` value is `null`. A tag on the chat doesn't change that, so the writer made no mistake and the export isn't broken.

The billing code should treat the `null` row as expected, read it whenever client totals are summed, and note that a client's tagged figure leaves out part of the cost of any Research run.